# Review Comments on a Draft Runbook for Linking Cloud Accounts to Anthropic

The draft below describes how a team links its AWS accounts, Google Cloud projects, and Azure subscriptions in Anthropic's Verification Portal, so that approved Anthropic programs apply where the team uses Claude. Four lines need changes.

> "Link every Azure subscription in the portal ourselves."

Add an exception. When our own customers use Claude through our product on Claude in Microsoft Foundry, we must not link that Azure subscription. Our Anthropic account team links the Foundry organization instead.

> "For EFS or ZDR on Amazon Bedrock, use the normal portal steps."

This is wrong. To get Enterprise Frontier Safeguards (EFS) or zero data retention (ZDR) on Amazon Bedrock, the link is started from AWS. EFS has one procedure and ZDR for end customers has another. For ZDR that covers the company's own use, the first move is to ask the account team how to start.

> "Existing data retention settings need no attention."

Replace this with a gate. If an account already has ZDR or a data retention exemption, or if the organization offers ZDR to end customers, contact the account team before linking. The setup begins with a check for reasons to wait, and the runbook should say so.

> "Refresh whenever convenient; we can roll it back."

We can't. A refresh is for the case where Claude Models on Google Cloud (Anthropic managed) or Claude Platform on AWS was set up after the account was linked. It verifies the account a second time and links the account's new Claude Platform organization to ours. We are unable to undo that link ourselves, so the same check for reasons to wait comes first.